**If the session is interrupted during approval, does my custom tool still execute?**

*I use the basic TypeScript streaming loop for Claude Managed Agents: on an `agent.custom_tool_use` event with `evaluated_permission: "ask"`, I await a person's approval, send the confirmation, then run the tool. I figured an interrupt would cancel the pending call on my side too.*

With that loop, it doesn't. If an interrupt closes the call before the tool starts, for example while someone is approving it, the tool still runs. The loop awaits the approval inline and then goes straight on to execution. Anthropic's reference custom tool loop handles this case. It tracks each call's state from the session's own events, and the approval and tool functions you give it take an `AbortSignal` and should stop when it aborts.